Naming style trips up a developer building a coffee subscription chat in TypeScript: should request options be camelCase or snake_case when the server holds the conversation?

Both appear. The helper for message threads, a beta Messages API feature that lets each turn send only new messages, ships in `@anthropic-ai/sdk` 1.2.0 and later. API fields such as `max_tokens` and `cache_control` stay in snake_case, while the helper's own option `unsupportedRequestBehavior` is camelCase.

```typescript
import Anthropic from "@anthropic-ai/sdk";

const client = new Anthropic();

const thread = client.beta.messages.thread({
  model: "claude-opus-5-6",
  max_tokens: 16000,
  cache_control: { type: "ephemeral" },
  system: "You help subscribers pick coffee beans.",
  unsupportedRequestBehavior: "continue_unthreaded",
});

await thread.send({ role: "user", content: "I like fruity roasts." });
const reply = await thread.send({ role: "user", content: "What should I try next month?" });
```

Every turn goes through an awaited `thread.send` call; the first creates the thread and later ones continue it.